Three weeks into her job at a physical therapy staffing firm, a new coordinator still has no clear picture of the independent therapists on the books. She wants to see who they are, who has not finished their starting paperwork, and what licenses they have shared.

The `finding-contractors` component of the Wingspan plugin for Claude handles this kind of lookup. It finds, filters and inspects the contractors a company pays through Wingspan, including who still has onboarding paperwork outstanding and which licenses they share. Its description lists "who do we pay" as a question to use it for. The coordinator can open with that question to Claude, narrow the results to therapists with onboarding paperwork outstanding, and then inspect individual contractors from the list.